**How do I get a JPEG of a recipe card into a Claude chat?**

There are two ways to upload a file to Claude. The first is to click the (+) button in the chat bar, which lets you browse through your files and pick the photo. The second is to drag the file and drop it into the chat box area.

A JPEG photo of the recipe card works, and Claude supports various other upload formats too. With the file attached, describe what you want done with it, such as reading the handwriting and turning it into a digital recipe card.